A site reliability engineer named Hana has started writing a shell function that computes request signatures by hand, because she needs to edit a monitoring agent from a terminal and her team reaches Claude through AWS.

The function is unnecessary. On Claude Platform on AWS, a curl request to the Managed Agents Update Agent endpoint is signed with AWS Signature Version 4 (SigV4) through two curl options:

```bash
--aws-sigv4 "aws:amz:$AWS_REGION:aws-external-anthropic" \
--user "$AWS_ACCESS_KEY_ID:$AWS_SECRET_ACCESS_KEY"
```

The first option carries the region and the signing service name, which is `aws-external-anthropic`. The second supplies the AWS access key ID and the secret access key, joined by a colon. Hana adds both to her request to `https://aws-external-anthropic.$AWS_REGION.api.aws/v1/agents/$AGENT_ID`, alongside the beta header `anthropic-beta: managed-agents-2026-04-01`.